Priya had just moved to a new laptop and was setting up her data pipeline project. Partway through a session, Claude Code stopped with `Command failed with ENOENT: <command>`, with the name of a program in place of `<command>`, followed by `Executable not found in $PATH`.

That pair of messages means Claude Code could not find the program on `PATH`, the list of folders searched for executables. The fix has two steps. First, Priya makes the program available: she installs it if it is missing from the machine, or, if it is already installed, she adds its folder to her `PATH`. Second, she starts Claude Code again, and she does so from a shell that can find the program. The shell she launches from matters, so she confirms that the program runs in that shell before starting Claude Code there.